Two install credentials were issued while a wine-import business got its stock lookup connected to Claude Enterprise, because the first attempt was abandoned. Both are being cancelled today, and the developer asks whether anything else needs checking.

The credentials are setup tokens for an MCP tunnel, and each one was able to add a certificate authority (CA) to that tunnel. Revoking a token leaves in place any CA that it added. The developer therefore works through this sequence once for each of the two tokens:

1. An Owner revokes the token under **Setup tokens** on the tunnel's page in claude.ai, if it isn't revoked yet.
2. The developer prints the CA fingerprint of every install of the tunnel.
3. The Owner compares those fingerprints with **Certificates** on the tunnel's page.

A tunnel that never had a setup token created for it needs none of these steps.